A buyer writes to a jewelry maker on Etsy: the necklace has not arrived, and she wants to know whether it is lost. The jeweler wants to send an accurate reply and does not want to guess.

The plugin Order Management for Etsy, listed in the Claude marketplace, includes a skill called `where-is-my-order` for such messages. It answers an Etsy buyer who asks where the order is, when it ships or whether it is lost, and it uses the real order status to do so. The skill is meant for when a seller gets a delivery question or wants a reply about a late parcel. The jeweler would bring the buyer's question to the chat and ask for a reply, which then rests on the actual status of that necklace order.